Archiving is the step that permanently ends the scheduled deployments (timed agent runs) of a person who has left or lost their role on self-hosted Claude Managed Agents. Until then, those deployments go on starting sessions in the person's name. As an administrator:

1. Find the person's subject in your identity provider. It is the `sub` claim, unless `subject_claim` is set to a different one.
2. List the scheduled deployments for that subject.
3. Check that every result shows the person as creator.
4. Archive each deployment the person created.